A veterinary clinic's appointment assistant, written in Rust, sends every Claude request through one helper that ends in `client.messages().create(...)`. Its developer now wants to try something Anthropic still labels as a preview and is unsure whether that helper will do.

It needs a second path. In the Claude API Rust SDK (the `anthropic` crate, itself in beta), beta Messages requests go through `client.beta().messages()`, and the types they accept live in `anthropic::types::beta::messages`. The regular `client.messages()` path, with types from `anthropic::types::messages`, stays in place for ordinary calls. Each beta feature also needs its header, added with `add_beta()`. Here the feature is server-side refusal fallbacks:

```rust
use anthropic::Client;
use anthropic::types::beta::messages::{BetaFallbacksParam, BetaMessageParam, MessageCreateParams};

let client = Client::from_env()?;
let params = MessageCreateParams::new(
    "claude-opus-5-6",
    [BetaMessageParam::user("Is there a vaccination slot on Friday?")],
    16000,
)
.add_beta("server-side-fallback-2026-07-01")
.fallbacks(BetaFallbacksParam::Default);
let message = client.beta().messages().create(params).await?;
```